`goproxy.io`, like `go.dev` and `proxy.golang.org`, is one of Go's module services and sites, and under `limited` networking in Claude Managed Agents (beta) these accept only some `GET` and `HEAD` requests from the sandbox. Listing them in `allowed_hosts`, the array of reachable hosts, leaves that restriction in force. With the Python SDK `networking` value below, other requests to these two hosts are still not accepted:

```python
{
    "type": "limited",
    "allowed_hosts": ["goproxy.io", "go.dev"],
}
```